**What Claude 101 teaches**

Claude is an AI assistant made by Anthropic. A person works with it by chatting, and it can serve as a collaborator on whatever that person cares about, whether the matter belongs to work or to home life. Claude 101 is a course on Claude Academy, presented by Anthropic's education team, that teaches people how to work with Claude.

The course has three broad aims. Learners come to understand what Claude is, they learn what it can do, and they learn how to collaborate with it effectively. The last aim covers two settings: working directly in Claude, and working with Claude in the tools a person already uses.

Claude 101 welcomes three kinds of learner. The first has never tried AI, though perhaps a friend showed them something made with it and they want to know how it was done. The second is just getting started and wants to know how Claude can help with their work. The third has used Claude for a while and suspects they are only scratching the surface.

The course starts from common beginner questions. Opening Claude presents an empty box that accepts almost anything, and it is not obvious what to say. Newcomers also keep hearing four words, namely connectors, artifacts, projects and skills, without knowing what those things are or what they do. Claude 101 is meant to help answer both kinds of question, and it ties the answers to the goals that matter to the learner.